# Custom tool permission policies in the Anthropic Terraform provider: three cases compared

Version 0.2.0 of the Anthropic Terraform provider (2026-12-15) gave the custom tools of `anthropic_beta_agent` and `anthropic_beta_bedrock_agent` a `permission_policy`, like the one that toolsets take. A custom tool accepts one of three values:

```hcl
permission_policy = { always_allow = {} }
permission_policy = { always_ask = {} }
permission_policy = { auto = {} }
```

What happens to a policy that someone set outside Terraform depends on the resource type and the provider version.

| Case | Behavior | What the plan shows |
|---|---|---|
| `anthropic_beta_agent`, since 0.2.0 | A custom tool with no `permission_policy` gets `{ always_allow = {} }`, which Terraform plans, sends and saves. | The value itself, including an outside policy going back to `always_allow` |
| `anthropic_beta_bedrock_agent`, since 0.2.0 | The service fills in a policy that the configuration leaves out. Editing or moving such a tool loses a policy set outside Terraform. | Only "(known after apply)" |
| Staying on 0.1.0 | Updating an agent resets an outside policy to `always_allow`, even when the update doesn't touch the tool. | Nothing about the reset |

The three cases differ mainly in how much a reader of the plan can see. On `anthropic_beta_agent` the reset is spelled out, and it can be avoided in two ways: write the policy in the configuration, or list it under `ignore_changes`. On `anthropic_beta_bedrock_agent` the plan does not name the value. On version 0.1.0 the plan gives no sign of the reset.